# Sign-off procedure: Claude Enterprise MCP tunnel on three Docker Compose hosts

Two people carry this out: an operator with access to the hosts and a member of the organization with a claude.ai account. The MCP server must already have a connector. A research preview tunnel must be on release 3.0.0 or later. The operator runs each command from the install's deployment directory, the default location for Compose diagnostics.

**1. Operator: confirm the connect token was accepted.** On each host, search the tunnel client's log:

```bash
docker compose logs tunnel-client | grep -E "relay authenticated|at capacity"
```

Continue when the `relay authenticated` lines list your route names and `at capacity` is absent. Don't sign off yet, because this output leaves the current connection, the domain, and the certificate unproven.

**2. Member: make a real tool call.** Find the connector in your connector settings in claude.ai, click **Connect** to sign in, and ask Claude to use one of the connector's tools.

**3. Operator: read the proxy log within 2 minutes.** On each host:

```bash
docker compose logs --since 2m mcp-proxy | grep "request completed"
```

Locate the entry with the connector's hostname in `request_host`. A `status` of `200` or `202` at the time of the request shows a working tunnel.

**4. Both: cover every host.** Repeat steps 2 and 3 until all three hosts have logged a new line. If the procedure you're following names one install to test, test that install instead.

**5. Operator, if the call failed: collect both logs.** The last 15 minutes are the starting material for tracing the failure:

```bash
docker compose logs --since 15m tunnel-client
docker compose logs --since 15m mcp-proxy
```